Choosing where to trial an autonomous selling system is a product lead's problem this quarter; he needs a customer group and a measurable goal. Cox Communications made both choices explicit for the agentic go-to-market pilot it was running with Accenture, as reported in Anthropic's June 29, 2026 case study. The segment was small business buyers who purchase a single product digitally, a slice that is challenging to serve with dedicated human attention. The target was on the order of 1,000 new customers in four to six weeks, a goal and not a reported result. The pilot was meant to prove a repeatable pattern. Eric Pace, Cox's Head of AI, called it "a blueprint we can apply everywhere," aimed at Cox's goal of making the company 10x what it is.